**Troubleshooting: Claude asked for a file edit, but the file is unchanged**

*Symptom.* You called the Messages API from Python with the text editor tool and `claude-opus-5-6`. The reply says it will fix a bug, yet nothing on disk was modified and no closing explanation arrived.

*Check the stop reason.* A value of `"tool_use"` means the response is a request for your application to run a command such as `view` or `str_replace`. The final text explanation comes later, in a response with `stop_reason: "end_turn"`.

*Check that your code runs the command.* The tool is client-side, so the edit happens only when your application performs it. Scan the response for `tool_use` blocks and pass each to your own handler, here called `handle_editor_tool`:

```python
for content in response.content:
    if content.type == "tool_use":
        result = handle_editor_tool(content)
        tool_result = {
            "type": "tool_result",
            "tool_use_id": content.id,
            "content": result,
        }
```

*Check the identifier and the role.* The `tool_result` block belongs in a `user` message, and `tool_use_id` must equal the `id` of the `tool_use` block being answered. After a successful replacement, `content` can be a short string such as "Successfully replaced text at exactly one location."

*Check the follow-up request.* Building the result is not enough, because it has to be sent in a new `client.messages.create` call. That call declares the tool again with `tools=[{"type": "text_editor_20250728", "name": "str_replace_based_edit_tool"}]`. Its `messages` list holds, in order, the earlier messages, the assistant turn with both its text block and its `tool_use` block, and the user turn carrying the `tool_result`.